**Q: I'm taking the NextGen Bar Exam. What kind of practice questions will the law-student plugin give me?**

For a NextGen student, the bar-prep-questions skill in Anthropic's claude-for-legal repository tells Claude to generate NextGen-style questions instead of classic MBE (Multistate Bar Examination) questions, and to say so. The skill describes that style as integrated foundational concepts across subjects, with some shorter scenarios that have selected-response answers.

Two NCBE references bound the work. Your NCBE-listed subject outline is the subject universe from which questions are drawn. For format, the skill has Claude refer you to the released NextGen sample questions on the NCBE site as the current authoritative format, and mimic their structure.